**Starting a sign-in from scratch**

Adaeze, a QA tester, signed in to a staging MCP (Model Context Protocol) server with the wrong test account. She wants the next command-line run to forget that sign-in, and she has been hunting for a file to delete.

The MCP Inspector CLI does this with `--relogin`, which deletes that server's stored OAuth state before connecting. The flag has a second effect: when the authorization server advertises a revocation endpoint, the CLI also revokes the grant there. Adding `--no-revoke` skips the revocation while still deleting the stored state.

```bash
# Delete stored state, and revoke the grant if a revocation endpoint is advertised
mcp-inspector --cli --config ./mcp.json --server myserver --relogin --method tools/list

# Delete stored state without revoking
mcp-inspector --cli --config ./mcp.json --server myserver --relogin --no-revoke --method tools/list
```